The `CLAUDE.md` contributor guide in the anthropics/anthropic-sdk-python repository has two rules about names. The first says to name things for what they mean, not how they are built: its example prefers `TRANSIENT_ERRORS` to `RETRYABLE_EXCEPTION_TUPLE`. The second covers defaults. When a default appears in a signature or a docstring, it uses the named constant and not a copy of the constant's value. The guide's `RetryConfig` example refers to its defaults by name:

```python
max_retries: int = DEFAULT_MAX_RETRIES
retry_on: tuple[type[Exception], ...] = TRANSIENT_ERRORS
```